**When Keep only your organization ID and restrictions on disk takes effect**

The **Keep only your organization ID and restrictions on disk** switch in the Enterprise Admin Console trims the configuration copy that Claude Desktop 2.7032.0 and later stores on a device. A running app trims its copy at its next configuration check, which happens every 10 minutes by default, and no relaunch is needed. An app that isn't running trims its copy at the next launch that downloads the configuration.